**Seeing a Plugin's version history**

An administrator in a Claude Enterprise organization who wants every version of a given Plugin, starting with the most recent and moving back in time, sends a `GET` request to `/v1/organizations/plugins/{plugin_id}/versions`. Anthropic's Plugins API calls this operation List Plugin Versions. Claude Platform (Claude Console) organizations cannot use the Plugins API, and neither can organizations that have HIPAA readiness enabled.